At an engineering consultancy, every employee pastes the same paragraph into new conversations: use metric units, British spelling and the firm's project codes. People forget, and the IT lead wants to state it once for everyone.

For a third-party (3P) deployment of Claude Desktop, the setting is `organizationInstructions`, added in v1.37937.0 on 2026-08-25. It holds organization-wide instructions that are appended to Claude's system prompt, the standing text that frames a session, in Chat, Cowork and Code sessions. The limit is 3,000 characters. The IT lead can set it through device management, a local configuration file or the bootstrap response, which is the configuration that the app fetches from a bootstrap server. One caution applies: these instructions are guidance the model follows, not an enforced control. They suit house style, but they can't be relied on to block anything.